A developer at a trade association is looking at a list of checkboxes in Zoom Marketplace. His team hosts ordinary staff calls now and plans large member broadcasts later, and he isn't sure which boxes to tick.

For a General App, the RTMS webhooks reference in the partner-built Zoom plugin (anthropics/knowledge-work-plugins) names four events to find by searching "rtms" in the event subscription:

- `meeting.rtms_started`
- `meeting.rtms_stopped`
- `webinar.rtms_started` (if using webinars)
- `webinar.rtms_stopped` (if using webinars)

Each "started" event is sent when the RTMS stream is ready, and each "stopped" event is sent when that stream ends. The two meeting events are the baseline selection. The webinar pair is conditional, so he can leave it unchecked while the app handles only meetings and select it once the member broadcasts run as Zoom webinars.